# Briefing: Firecrawl's Claude Tag Deployment

**Company.** Firecrawl is a North American software startup whose customers include Replit, Zapier and Retell. It helps more than 1.5 million users pull live web information into the AI tools they already use. Through its Alexandria library, AI agents reach official data providers, Firecrawl's own indexes and the live web with a single API.

**Product.** The deployment uses Claude Tag, Anthropic's agent for team channels, inside Firecrawl's Slack. All details here come from Anthropic's case study on the company.

**Setup.** Support and engineering channels came first, along with the channel for Firebrain, which is Firecrawl's internal collection of company knowledge, skills and tools. The team next connected GitHub and BigQuery analytics, the latter with read-only access. Because every channel holds its own shared instructions and tool access, someone who has just joined can tag Claude with no local setup.

**Model.** Claude Tag ran on Claude Opus 5 until Firecrawl moved it to Claude Opus 5.5 within two days of that model's September release. Claude Opus 5.5 has a 1M-token context window. The case study says the move was made because Claude Opus 5.5 is faster, does better work and costs less to run.

**Results.** Counting from late June 2026, Claude opened 773 pull requests through Claude Tag. The team had reviewed and merged 620 as of November 5, which is about 80% and works out to more than 30 merged changes a week on average. October alone accounted for 310 opened and 252 merged, and the case study describes the pace as growing.

**Plans.** At the time of the case study, the team was building more systematic pull request testing. Eric Ciarla, cofounder and Chief Growth Officer, added: "I would like to extend the workflows that help across the company, from gathering research to preparing launch material and answering questions about our data."